**Q: One `user` message, caption first, then the finished output of an async call. The Claude Messages API gives me a 400. Quickest repair?**

Swap the order. The finished output is a late result, meaning a `tool_result` that follows the call's earlier `status: "running"` result. A caption or image ahead of it in the same message triggers `` `tool_result` blocks must come before other content ``. Move that message's `tool_result` blocks to the front and let the caption follow. In Python:

```python
results = [b for b in content if b["type"] == "tool_result"]
others = [b for b in content if b["type"] != "tool_result"]
content = results + others
```

If another `user` message sits directly before this one, check it as well, because the API merges the two.